**How to Build the Ranked Shortlist in a Claude API Cost Report**

In the `/claude-api cost-optimize` workflow, the ranked shortlist is a table of candidate cost levers (ways of cutting Claude API spend, such as caching or batching). Build it in four moves.

1. **Fetch current figures.** Nothing is sized until you have retrieved Anthropic's Pricing page and the platform guide "Optimizing for cost and intelligence". Take every per-model price from the live Pricing page. A rate recalled from memory is never an acceptable input.

2. **Use the required columns.** The header is fixed:

```
Lever | Type (free win / tradeoff) | Savings ceiling | Data source (measured / usage logs / code estimate)
```

A free win lowers cost without reducing output quality, while a tradeoff exchanges cost for intelligence. The last column tells the reader whether the figure came from a measurement, from usage logs or from an estimate based on code.

3. **Match the ceiling to the evidence.** Express each savings ceiling in the unit tier that your data supports.

4. **Add the caption.** Label the table "ranked by savings ceiling, not application order." Without that label, a reader could take the top row as the first diff to apply, which is a separate sequence.

Once finished, the table takes third place in the report. It follows the opening assumptions (scope, quality bar, baseline, platform, and pages fetched with their dates) and the token profile. After it come the proposed changes, the levers skipped with reasons, and finally the next step or approvals needed, which is a measurement budget request, an eval prerequisite or "no changes recommended".